**Ten minutes and one use**

Ten minutes is the lifetime, and one use is the limit, of the value that `auth.claude.com` returns when your back end pushes an approval's details to it. That value is the `request_uri` in Linked billing, a Claude Platform OAuth beta. Your back end puts it in the query string with `client_id` and redirects the browser to `https://auth.claude.com/oauth/authorize`. If a customer clicks the link button a second time, send another pushed authorization request rather than reusing the earlier URL.